**Can the token that set up a tunnel also call Claude through it?**

Not on the strength of its setup scope. Programmatic setup of an MCP tunnel (research preview on Claude Platform) uses a Workload Identity Federation rule with `workspace:manage_tunnels`, and that scope doesn't open the Messages API. To ask Claude to use a tunneled Model Context Protocol (MCP) server with a federation token, get one issued for the workspace where you created the tunnel, carrying `workspace:developer` or `workspace:inference`.